**Q: EFS application shows Not eligible yet and gives no reapply date anywhere. Now what?**

Click **Contact support**. That's the route whenever the application's page in Anthropic's Verification Portal shows **Not eligible yet** without saying when your company can apply again.

The other case is simpler. If the page does state when you can reapply, hold off until then and click **Apply again**.

As for the status itself, **Not eligible yet** on an Enterprise Frontier Safeguards (EFS) application covers two situations: Anthropic didn't approve the application, or an approval that your company had has ended. The next step doesn't depend on which one applies, only on whether a reapply time is shown. EFS is in beta.